`client.skills.delete` in the Python SDK for the Claude API removes an Agent Skill (a folder of instructions, scripts and resources) and every version of it in one call. This holds for the current Skills API, meaning requests without the `skills-2025-10-02` beta header. With that header, the delete is rejected with a 400 error for as long as the Skill has any version.

```python
client = anthropic.Anthropic()

# Removes the Skill and all of its versions
client.skills.delete(skill_id="skill_01AbCdEfGhIjKlMnOpQrStUv")
```